Choosing the wrong organization for Claude user profiles isn't something you can fix by linking again. Say an AWS account that calls Amazon Bedrock was linked to one Anthropic organization, and you now want it linked to the organization that serves your end customers on the Claude API. The Verification Portal refuses the account because it is already linked elsewhere, and you can't unlink it yourself. A project on Claude Models on Google Cloud (Google managed) is refused in the same way. To move the link, contact your Anthropic account team.